**Q: Can't an Agent Skill just use docx-js for everything, including changes to Word files that already exist?**

Anthropic's example document-modification Skill doesn't work that way. It uses the docx-js library for new documents and sends existing .docx files down a separate path that works on the XML. After a first step that decides whether the task is creation or editing, the two branches read:

```markdown
2. Creation workflow:
   - Use docx-js library
   - Build document from scratch
   - Export to .docx format

3. Editing workflow:
   - Unpack existing document
   - Modify XML directly
   - Validate after each change
   - Repack when complete
```

A brand-new file is therefore built from nothing and exported. An existing file is unpacked, its XML is changed by hand with a validation after every change, and it is repacked once the work is finished.